A clinic booking service lets a Claude agent reserve appointment slots through the service's own code. The team is about to add automatic reconnection, and its worker process sometimes restarts, wiping everything held in memory.

With Claude Managed Agents in C# (beta, under `client.Beta`), one change comes before reconnects. The function that runs custom tools, which are tools executed by the client, should store each call's ID before it starts and store the output before it sends the result. That storage must outlive the client. It is needed because a call whose result failed to send looks like it is still waiting.

After a reconnect, a stored call is never run again. The client resends the saved output in a `BetaManagedAgentsUserCustomToolResultEventParams` with `CustomToolUseID` set to the call's ID. If there is no output to resend, it sends an error result (`IsError` true) saying that the outcome is unknown.